A build engineer named Kofi runs an agent on a modest shared machine and wants only a handful of helper agents working at the same moment.

The Claude Agent SDK limits simultaneous subagents, the separate agent instances that Claude spawns, with the environment variable `CLAUDE_CODE_MAX_CONCURRENT_SUBAGENTS`. The default is up to `64` at once. In TypeScript, Kofi sets it through the `env` option:

```typescript
env: { ...process.env, CLAUDE_CODE_MAX_CONCURRENT_SUBAGENTS: "5" }
```

At the limit, Claude Code refuses to spawn another subagent and returns `Concurrent subagent limit reached`. Kofi sees that text as a `tool_result` block in the message stream, and Claude receives the same block as the Agent tool's result.

The behavior holds for TypeScript SDK v0.3.219 and Python SDK v0.2.127 and later, which bundle Claude Code v2.1.219 or later. Earlier releases may lack a limit or default differently.